**Channel connections in Claude Tag**

A channel connection gives Claude Tag, Claude in Slack, access to a tool or service from a particular channel. When Claude says it has no connection for a service you expected, the channel likely hasn't been given one. Ask your admin, the person who manages your organization's Claude account at claude.ai, to add a connection for this channel. After it's added, ask Claude to use the service by name or start a new thread.